A programmatic check grades a Claude app's output with code, for example by exact match, substring search or JSON schema validation. It is deterministic and free, which makes it attractive in an eval. The selection rule favors the cheapest grading method that genuinely measures what the developer cares about, so this kind of check wins when it truly captures the property. When the property needs judgment, low cost is not a sufficient reason to use it.